A freelance app developer, Sofia, has a notebook of back-to-back code cells with no prose, comments that restate each line, a model name repeated in six places, and a key set like this:

```python
os.environ["API_KEY"] = "your_key"
```

The cookbook-audit skill in the anthropics/claude-cookbooks repository, which audits Anthropic Cookbook notebooks, has code-presentation rules for each issue. Every code block should be preceded by explanatory text. After code runs, the notebook should say what was learned. Comments explain why, not what, and variable names should be meaningful. `MODEL` is defined as a constant at the top, and `dotenv.load_dotenv()` is used instead of `os.environ`.

Sofia adds prose before and after each cell, rewrites her comments, and changes the top of the notebook:

```python
dotenv.load_dotenv()
MODEL = "claude-sonnet-5-5"
```